**One process or two: how the split changes your duties**

Self-hosted work in Claude Managed Agents (beta) goes through two steps. Something claims a work item from the environment's queue, and a worker runs the session. A claimed item can carry a `secret` (`Secret` in C# and Go) that Anthropic issues for that session. When it is present, the worker authenticates with it, and the worker also needs it to mount memory stores.

**Both steps in one process.** No forwarding code is needed. `EnvironmentWorker.run()` (Go: `Run()`) claims sessions, runs them, and passes each secret along. The command `ant beta:worker poll` behaves the same way when `--on-work` is absent.

**Your code in the middle.** Delivery becomes your job, and the route depends on what did the claiming.

| Claimed by | Where the secret appears | How the worker receives it |
| --- | --- | --- |
| `ant beta:worker poll --on-work` | `secret` field of the JSON on your script's standard input | `ANTHROPIC_WORK_SECRET` in the sandbox's environment |
| Python `work.poller()`, TypeScript `new WorkPoller()`, or Go `environments.NewWorkPoller()` | `secret` (Go: `Secret`) on each claimed item | `ANTHROPIC_WORK_SECRET`, or an argument to the handler method |

The handler method is the second way to use `EnvironmentWorker`. It serves a work item that was already claimed: `handle_item()` in Python, `handleItem()` in TypeScript, `HandleItem()` in Go. Its secret argument is `work_secret`, `workSecret`, or `WorkSecret` respectively.

The SDK pollers exist for developers who want to claim work from their own program. A poller hands over each claimed session, and launching the sandbox is up to that program. On either route, send the secret only into the sandbox serving that session, and never write it to a log.